**Reference mapping (label transfer)**

Reference mapping, also called label transfer, is a way of annotating cells. It takes a model that was pre-trained on annotated reference data and uses it to predict cell types in new query data that has no annotations. The label transfer reference of the scvi-tools skill, part of the bio-research plugin in Anthropic's knowledge-work-plugins repository, claims two advantages for the approach: it is faster than re-clustering, and it is more consistent across studies.